Looking over traffic after an upgrade, an engineering manager at a media company notices requests to a model that none of her developers selected. Her team uses Claude Code behind a Claude apps gateway, and she wants to know where those requests come from and what happens if the gateway lacks that model.

A change in Claude Code 2.1.295 can explain it. Behind a Claude apps gateway, background requests began using Haiku 4.5 instead of the session's model. Before that release they went to whichever model the session was on.

Her second question has an answer in the same change. Where the gateway does not serve Haiku 4.5, background requests fall back to the session's model.